AEO & AI Overview Optimizer is a plugin by Automations.app that is listed in the Claude plugin marketplace. It bundles 16 Agent Skills, each a separately named skill for one kind of work on AEO and Google AI Overviews. The listing describes the skills as "evidence-based." Among the included skills are `aio-diagnosis-triage`, `aio-answer-first-rewrite` and `aio-attribution-verification`.